How should a deployment disable an Anthropic credential variable that it no longer needs? Leaving the name in place with no value looks harmless, but the Anthropic SDK resolves credentials through a ranked chain of sources, and a variable set to an empty string can keep its position in that chain. This matters for a service meant to rely on a lower-ranked source, such as a configuration profile or Workload Identity Federation. The safe step is to unset the variable so that it does not exist at all.

```bash
unset ANTHROPIC_AUTH_TOKEN
```